`marketplace.json` is the file in which a plugin marketplace lists its plugins. Since Claude Desktop v19.28495.1 (2026-12-15), that list has decided whether a plugin keeps loading in the Claude tab of third-party (3P) deployments. The release made a plugin stop loading there once its marketplace's `marketplace.json` no longer listed it, which matched how Code already behaved. Plugins that had been taken off a list before the update stopped when the update arrived.